# Case file: six plugin requests for one Claude Tag Bundle

An administrator at a Claude Enterprise organization collects six plugin requests for the engineering Bundle, the instructions and access that Claude Tag attaches to the team's Slack channels. She plans one call to Update Bundle Plugins in the beta Claude Tag API. All six plugins count as *added*, meaning that the Bundle doesn't hold them yet, and the API checks only added plugins.

| Request | Facts | Outcome |
| --- | --- | --- |
| 1 | A developer's own plugin | Refused: the organization must own it, or Anthropic must publish it |
| 2 | From an Anthropic marketplace that the organization hid | Refused |
| 3 | Organization-owned, withheld by content scanning | Refused |
| 4 | Organization-owned, and one group of members has its own installation setting for it | Refused |
| 5 | Shows `not_available` because nobody chose a setting | Not blocked by that value |
| 6 | No organization-wide setting, and an administrator set the marketplace default to `not_available` | Refused |

Request 5 would also be refused if an administrator had set `not_available` on the plugin itself.

Sent together, the six IDs produce `400` with `plugin_not_available`, and nothing is stored, including request 5. She therefore sends the Bundle's existing plugins plus request 5 only.

Before the call she confirms three more points. Some plugins from Anthropic's marketplaces need the marketplace added or the plugin approved in claude.ai first. Skills must not be turned off in claude.ai, although plugins that Anthropic publishes for Claude Tag are exempt from that condition. Finally, an organization with restricted changes might be unable to add any plugin at all.